A team lead at a small web agency was browsing the Claude marketplace for an add-on that could help with code quality. Before installing anything, she wanted to know who had built the one she was looking at and where it sat in the catalogue. The plugin was Codetenet, and its listing answers both questions. Codetenet is made by Kasadara Technology Solutions, and it is filed under two categories, Engineering and Code. Its developer tier is Verified, which in the Claude marketplace marks plugins from developers whose identity Anthropic has verified. The listing page, at claude.com/marketplace/plugins/codetenet, carries an "Add to Claude" button that opens in a new tab. With the maker, the categories and the tier noted, she could pass the link to her developers.